# Worked example: four obstacles to Code Mode with agent teams

Priya wants to try Code Mode, the experimental and off-by-default Claude Code feature in which Claude writes JavaScript to make tool calls. She uses agent teams, exports OpenTelemetry data, and runs a version older than v2.1.326. She starts a new session after each fix.

**`it can't be used together with agent teams yet`.** She could stay on her version by unsetting `CLAUDE_CODE_EXPERIMENTAL_AGENT_TEAMS`. She wants to keep agent teams on, so she needs v2.1.326 or later.

**`OpenTelemetry is on`.** Staying on a version that shows this reason means unsetting `CLAUDE_CODE_ENABLE_TELEMETRY` and `ENABLE_BETA_TRACING_DETAILED`, which suits only someone who can work without OpenTelemetry export. Priya uses her events and metrics, so she updates Claude Code and meets Code Mode's telemetry settings requirement.

**`it only works with Opus 5.5, Sonnet 5.5 and later models`.** She had launched with the alias `sonnet`, and aliases of that kind select older models on some providers. Her account can use Opus 5.5, so she gives the full model name:

```bash
claude --model claude-opus-5-5
```

A Microsoft Foundry user would pass the name of their deployment of a supported model.

**`it doesn't work in background jobs`.** This reason appears in a teammate's split pane, so Priya switches to the in-process display mode to run teammates in Code Mode. Had the reason appeared in her own session, the fix would have been a foreground start without `--remote-control`.